The **Workspace** dropdown menu on the Rate limits page of the Claude Console (`platform.claude.com/spending/rate-limits`) is the starting point for editing a workspace's rate limits by hand. Select the workspace there, then click **Edit** next to a model. This is the manual counterpart to the Set Workspace Rate Limits endpoint of Claude Platform's Rate Limits API, which sets and clears workspace limits from code using Admin API credentials.